The screens that Claude Opus 4.6 drafts for a podcast analytics dashboard look flat to their developer: five muted colors share equal weight, hex codes are scattered through the stylesheet, and every panel sits on a plain fill.

Two lines of Anthropic's sample `<frontend_aesthetics>` system prompt snippet, which encourages better frontend design, target these symptoms:

```text
- Color & Theme: Commit to a cohesive aesthetic. Use CSS variables for consistency.
Dominant colors with sharp accents outperform timid, evenly-distributed palettes. Draw
from IDE themes and cultural aesthetics for inspiration.
- Backgrounds: Create atmosphere and depth rather than defaulting to solid colors. Layer
CSS gradients, use geometric patterns, or add contextual effects that match the overall
aesthetic.
```

The CSS variables instruction answers the scattered hex codes, and the preference for dominant colors with sharp accents answers the even palette. Layered gradients, geometric patterns or contextual effects take the place of the plain fills. The developer adds the snippet to the system prompt.